Permitting a Claude project tag key (for example a cost code) on chats and sessions and making it mandatory there are separate settings, and the Compliance API feed at `GET /v1/compliance/activities` logs each under its own `action` on a `claude_project_tag_key_updated` activity. When the action is `"require_on_chats_and_sessions_updated"`, a true `require_on_chats_and_sessions` shows that an admin has made the key required. With `"allow_on_chats_and_sessions_updated"`, a true `allow_on_chats_and_sessions` shows that people may now attach the key. Each field stays null under every action but its own, so read `action` first.